Support staff at a houseplant-care app get a request from a member who wants the app cut off from her Claude account. She last signed in three months ago, and the Claude Console's **User events** tab, where staff would copy her **Connection ID**, covers only the last 28 days.

She can do it herself. With Sign in with Claude (beta), users unlink an app on claude.ai in **Settings > Account** under **External apps you signed in to with Claude**. That ends her sign-in connection, the lasting link that lets the app get new ID tokens without another sign-in.

The refresh token stops working at once and the access token within a few minutes. The ID token stays valid until it expires, 10 minutes after issue. An unlink can't be undone: linking again means signing in and approving offline access, which makes a new connection.